**Hack days, office hours and reusable patterns**

Spotting repeated work that deserves a rule or a skill, and good practices that should spread, is the job of `/champion-kit:patterns`. Running office hours, with an agenda and written-up answers, falls to `/champion-kit:office-hours`, which adds a calendar entry only if the connector allows and the user approves. Planning a hack day, either from the team's real backlog or as open-ended creative play seeded with starter ideas, belongs to `/champion-kit:hackathon`. Together these make up the "Run a play" group in Claude Code's Champion Kit plugin.